Halfway through writing a runbook for an airport parking reservation service, an engineer notices that the menu entry she clicked in claude.ai and the heading of the page that opened do not match. She wonders if she is in the right place, and where its off switch is.

She is in the right place. The **Security posture** item under **Organization settings** (https://claude.ai/admin-settings/security-center) opens a page headed **Security Center**. The off switch follows the heading's name: **Turn off Security Center** is in the actions menu at the end of the page's header row. Only an **Owner**, a **Primary owner**, or a member whose custom role has **Owner access** can turn the page off and on.

Her runbook needs one warning beside that step. After the page is turned off, the Compliance API's Security posture endpoint returns 404 for the organization until the page is turned on again.